Letting a model such as `claude-opus-5-6` look things up in a company knowledge base, and then cite what it found, begins with a plain custom tool definition in the Claude Messages API. Nothing in the definition mentions search results or citations; those belong to the `search_result` blocks that the tool returns. The definition only describes the lookup and its `query` input, and it is sent as an entry in the request's `tools` array, here under the name `search_knowledge_base`.

```json
{
  "name": "search_knowledge_base",
  "description": "Search the company knowledge base for information",
  "input_schema": {
    "type": "object",
    "properties": {"query": {"type": "string", "description": "The search query"}},
    "required": ["query"]
  }
}
```